**`claude-sonnet-5-6` in the advisor role**

`claude-sonnet-5-6` can be the advisor, the consulted model named inside the tool definition, for nine executors in the Claude API's beta advisor tool. An executor is the model in the request's top-level `model` field. The nine are `claude-haiku-4-5`, `claude-sonnet-4-6`, `claude-sonnet-5`, `claude-haiku-5-5`, `claude-opus-4-6`, `claude-opus-4-7`, `claude-opus-4-8`, `claude-sonnet-5-5` and `claude-sonnet-5-6` itself. It cannot advise `claude-opus-5-6`, `claude-opus-5-5` or `claude-opus-5`, and every Fable and Mythos executor excludes it too.